**Handing Claude the output of a finished async tool**

Once a slow custom tool finishes, two calls need results: Claude's `wait` call and the original call that was marked running. One `user` message covers both, and the final output can omit `status`. In the history, the wait is a `tool_use` block with empty input. These Python messages end the conversation:

```python
last_messages = [
    {"role": "assistant", "content": [
        {"type": "tool_use", "id": "toolu_02", "name": "wait", "input": {}},
    ]},
    {"role": "user", "content": [
        {"type": "tool_result", "tool_use_id": "toolu_02",
         "content": "A result arrived."},
        {"type": "tool_result", "tool_use_id": "toolu_01",
         "content": "227 passed, 1 failed: test_login"},
    ]},
]
```

They follow all earlier messages in a Claude API `client.messages.create` request whose `tools` still define the custom tool and the wait tool.